At a fitness subscription company, user growth lives in Amplitude while feature engagement lives in Mixpanel. Operations lead Ingrid stitches the two together by hand in a document, working out percentage changes on a calculator and writing a recap at the bottom.

Claude in Chrome, a browser extension for paid plan users, can compile metrics from several analytics tools into a single summary. Ingrid logs into both tools in Chrome, lists the metrics she wants from each, and asks for a summary for her weekly update.

The result can have sections labelled by source, such as "User Growth" from Amplitude and "Feature Engagement" from Mixpanel. It can show week-over-week changes beside figures like weekly active users and new signups, and it can close with a short written recap ready for the team update.